A furniture retailer's support chat lets shoppers attach pictures of damaged deliveries directly to their messages. The team has settled on a hard ceiling for how many pictures one request carries, and some long chats exceed it.

There is no edit-free way to enforce that ceiling by removing pictures on the client. Preserved thinking on the Claude API verifies that the history before a replayed `thinking` block is unchanged, and removing an image from an earlier user turn is diagnosed as `media_stripped`.

If the cap on user-turn media is unavoidable, strip deterministically, so the same images are gone on each replay, and strip down to the cap minus some headroom. The headroom leaves room for new pictures before the ceiling is reached again. The team should accept that each crossing of the cap is still a history edit.